Twice now, a bowling alley chain's developer has rerun the installer hoping for a fresh root certificate, and the fingerprint hasn't moved. This is expected on a Claude Enterprise MCP tunnel: the setup component keeps a stored certificate authority (CA) when it runs again. If no certificate was supplied at deployment and setup created the CA, the stored CA has to be deleted first, working in the cluster or on the first host, and then setup is run.

The order needs care. The tunnel has a limit of two CAs, and the stored one shouldn't be deleted until there is room for a new one. Deletion can't be undone, and nothing can renew the server certificate until setup passes. The developer therefore gets a setup token from an Owner beforehand and runs setup immediately after deleting.